**feat, fix and chore messages shown to Claude by example**

Given the input "Added user authentication with JWT tokens", the wanted output is:

```
feat(auth): implement JWT-based authentication

Add login endpoint and token validation middleware
```

A date-display bug in reports maps to `fix(reports): correct date formatting in timezone conversion`. Dependency updates plus refactoring map to `chore: update dependencies and refactor error handling`, followed by bullet points. These three pairs, closed by the stated style "type(scope): brief description, then detailed explanation", make up the sample commit-message Agent Skill on Claude Platform. It demonstrates the examples pattern, which supplies input/output pairs inside a Skill.